**`ExternalKeyValidateResponse`**

`ExternalKeyValidateResponse` is the Claude API object that reports the result of a validation roundtrip against the customer's KMS (key management service), from the beta External Keys endpoints. It has three fields:

```
type: "external_key_validation"
error: string or null
status: "failure" or "success"
```

A `status` of `"success"` means the encrypt/decrypt roundtrip succeeded. A `status` of `"failure"` means the roundtrip failed or timed out. The `error` field holds the error message when the status is `failure` and is null otherwise.